Once a test input for a Claude app holds several exchanges between user and assistant, "grade the output" no longer points at one obvious thing. It could mean the last reply alone. It could mean every assistant turn scored separately. It could also mean the entire path the conversation took from start to finish. These are final-response, per-turn and whole-trajectory grading, and the builder of the eval settles on one of them up front.